# Decision guide: which Anthropic Ruby SDK version covers your setup?

Pick the latest row that applies to you, and treat that version as your minimum.

| You want | Minimum version | Released |
|---|---|---|
| Token counting on the Bedrock client | 2.22.0 | 2026-12-16 |
| IAM user and root user caller types for Amazon Bedrock | 2.22.0 | 2026-12-16 |
| `proxy`, `stream_idle_timeout` or `webhook_key` on a cloud client | 2.23.0 | 2026-12-18 |
| `none` in Workspace `safeguards_storage` | 2.23.0 | 2026-12-18 |
| `claude-opus-5-6` or `claude-sonnet-5-6` as added to the SDK | 2.24.0 | 2026-12-21 |

**If you call Claude through Amazon Bedrock**, 2.22.0 was the release that let the Bedrock client count tokens. It also added the two caller types, IAM user and root user.

**If you configure a cloud client's connection**, go one step further. Cloud clients began accepting the three options in the table in 2.23.0.

**If you manage Workspace settings**, note that `safeguards_storage` is a Workspace field, and 2.23.0 gave it the value `none` for zero data retention.

**If you want the newer model names**, 2.24.0 added `claude-opus-5-6` and `claude-sonnet-5-6`. That release also introduced the `schema_enforcement_failed` stop reason, thinking titles, which were a beta feature, and support for Academy enrollments. Code that branches on stop reasons should account for the new value when moving to 2.24.0.